Priya chairs a small group of contributors to the Model Context Protocol (MCP) and thinks one of the rules about where conversations happen should change. She wonders whether getting agreement in chat would be enough.

It would not. The MCP project's communication policy sets out its channels, when a channel may be private, and where decisions are recorded. That policy was adopted by SEP-994, a Specification Enhancement Proposal (SEP), and the way to change it is a Process SEP. Priya therefore needs to write one, and SEPs are submitted as pull requests to the `seps/` directory of the modelcontextprotocol/modelcontextprotocol repository rather than as issues.

Wherever she argues her case, on Discord, on GitHub or in a meeting, the MCP Code of Conduct applies, because it governs every MCP communication channel.